Rate limits on the OpenAI SDK compatibility layer follow Anthropic's standard limits for the `/v1/messages` endpoint. The compatibility layer is the feature that lets an official OpenAI SDK send Chat Completions requests (`POST /v1/chat/completions`) to the Claude API, mainly for testing and comparing model capabilities, and those requests are subject to the `/v1/messages` limits.